`availableReportTypes` is the GraphQL query that the tres-report-create skill, in the TRES Finance plugin for Claude Code, treats as the source of truth for reports. It lists every report a TRES Finance organization supports, including ones absent from the skill's own tables.

```graphql
query { availableReportTypes { name exportType entitiesType llmDescription } }
```

When a requested report has no row in those tables, Step 1b of the skill tells Claude not to guess and to derive the trigger from the live schema with the introspection tools of the tres-mcp MCP server.